Claude Cowork saves what it creates directly to the user's working folder on their computer. Charts, summaries and slide decks all land there once Claude finishes them. Nothing has to be downloaded from the chat, and no extra steps are needed. A prompt can say where the files should go, for instance "Save the chart and a summary to my desktop folder."